**Expressing dollars, no limit, or a full block in a gateway spend cap**

A $500 cap on a Claude apps gateway is written as `"50000"`, because the spend limits admin API counts in US cents and expects a whole number inside a string. Removing the ceiling is done with `null`, which stands for unlimited. Stopping all requests is done with `"0"`, so `null` and `"0"` have opposite effects. Each of these values belongs in the `amount` field of the body posted to `/v1/organizations/spend_limits`, as in this $100 daily cap:

```json
{"scope": {"type": "rbac_group", "rbac_group_id": "contractors"}, "amount": "10000", "period": "daily"}
```